# True or False: Structured Outputs Helpers in PHP and Ruby

These statements concern the schema helpers that the Anthropic PHP and Ruby SDKs provide for structured outputs, a stable Claude API feature that returns JSON matching a schema on supported models such as Claude Haiku 5.5 (`claude-haiku-5-5`).

**"In Ruby, array limits are set on `Anthropic::ArrayOf`."** False. `min_items:` and `max_items:` are passed to `required` or `optional`. With `FamousNumber` as a nested `Anthropic::BaseModel` subclass, the correct form is:

```ruby
required :numbers, Anthropic::ArrayOf[FamousNumber], min_items: 3, max_items: 5
```

**"In PHP, `minItems` takes any count."** False. In the `#[Constrained]` attribute, `minItems` is sent in the schema and enforced by the API, for 0 or 1 only. This property requires one or more `Address` objects, `Address` being a nested `StructuredOutputModel` class:

```php
#[Constrained(itemClass: Address::class, minItems: 1)]
public array $addresses;
```

**"`minLength` works like `minItems` in PHP."** False, despite the similar names. `minLength` and `maxLength` are removed from the schema before it is sent. Claude receives them as an addition to the field's description, and it is the SDK that validates the response against them.

**"Ruby's `Anthropic::UnionOf[T1, T2]` maps to `anyOf`."** True. It suits a field that may hold one of several types.

**"A Ruby field with two allowed values also needs `UnionOf`."** False. A fixed set of values calls for an enum, written `Anthropic::EnumOf[:a, :b]`. A ticket state that is either open or closed would be typed `Anthropic::EnumOf[:open, :closed]`.